`plugin_errors` and `plugin_warnings` are two arrays in the plugin marketplace validation report of the Plugins API for Claude Enterprise organizations. `plugin_errors` has one entry per plugin that a synchronization would skip entirely. `plugin_warnings` has one entry per plugin with warnings, each containing `name` and `warnings`. Both are keyed by the plugin's name in `marketplace.json`. A `plugin_warnings` entry looks like this:

```json
{
  "name": "name",
  "warnings": [
    {
      "error_code": "marketplace_sync_zipball_symlink_dangling",
      "message": "message"
    }
  ]
}
```